Switching members to a different version of a plugin, or adjusting how it is installed, is a write action in the Plugins API. The scope granting it on an Enterprise Admin API key is `write:plugins`, and it brings more with it: uploading plugins and versions, and deleting plugins, including personal ones that belong to members. Downloading files or inspecting plugins and their settings is what `read:plugins` is for.